On 3 September, a session was held on the tool integrations available for Claude in Microsoft Foundry hosted on Azure. It was later shown again as a recording, and the live element of that second showing was the chat, where Anthropic team members were scheduled to respond to viewers' questions. That pre-recorded showing was the rebroadcast of the webinar "Claude in Microsoft Foundry: Tool Integrations in Practice."